Some lawyers setting up Anthropic's litigation-legal plugin have never written down a risk framework or a reporting threshold. Claude is directed to point out such a gap openly and give the user a choice between working through it on the spot and leaving `[PLACEHOLDER]` in the practice profile for later. The interview is often what forces a user to articulate a framework, which is why its tone is meant to be socratic and not a checklist. These instructions come from the `cold-start-interview` skill in the anthropics/claude-for-legal repository.